**Launch review turns up an AI feature. Where does the claude-for-legal product counsel plugin send it?**

It goes to the AI Governance plugin, `ai-governance-legal`. In Anthropic's claude-for-legal repository, the product counsel plugin detects when a launch has an AI component and hands off to two commands. The first, `/ai-governance-legal:use-case-triage`, classifies the use case against the team's registry as approved, conditional or never. The second, `/ai-governance-legal:aia-generation`, runs an AI impact assessment (AIA) in the team's house style. This handoff is one side of what the README calls the plugin triangle of AI governance, product counsel and privacy, in which each plugin flags when another is needed and states the question to answer there.